A warehouse supervisor who uses Claude Free spent part of an evening in May 2026 answering research questions. He would like to know what came of the study, and he has set himself a monthly reminder to search the web for results.

The results may come to him instead. He took part through Anthropic Interviewer, a research survey tool that runs on Claude Free, Pro and Max. Under the terms for sessions completed on or after March 23, 2026, Anthropic may email participants to share published findings or insights from the research interviews they participated in. Watching his inbox is therefore worthwhile. Anthropic says that it may send such emails rather than promising that it will, so he could keep his reminder as a fallback in case no message arrives.